# Review notes on a draft transport proposal for MCP

A contributor drafted this plan for a reconnection change to a Model Context Protocol (MCP) transport binding, the layer that covers framing, delivery and connection lifecycle:

> I have designed new reconnection behavior for one transport. I will send it to the Core Maintainers as an SEP this week. It behaves slightly differently from other transports, but I have left that out to keep the text short.

**Comment 1: the plan opens with a solution.** Reconnection is in scope for the MCP Transports Working Group (WG), and that group works problem-first. Begin with a core problem statement in the `modelcontextprotocol/transports-wg` repository. The statement aligns the WG on the problem and its requirements before a solution gets defined.

**Comment 2: the SEP comes too early.** An SEP is how a solution is presented to Core Maintainers through the SEP process. In the Transports WG workflow that presentation follows consensus, reached under the group's decision-making process, and nothing in this plan shows that the WG has reviewed the design yet.

**Comment 3: the omitted difference belongs in the text.** The WG counts it as success when adopted transport-agnostic behavior is consistent across transports and binding-specific differences are explicit. Those differences also need validation through implementation evidence and applicable conformance scenarios. State how this binding differs and gather the evidence for it.

**Requested changes:** file the problem statement, develop the solution with interested participants, document the difference, and hold the SEP until the WG has consensus.